Fast mode is a Claude API feature that provides significantly faster output token generation. It launched on February 7, 2026 as a research preview for Claude Opus 4.6 and is set through the `speed` parameter. Output is up to 2.5x as fast, and the feature carries premium pricing. At launch, developers got access through a waitlist.